A platform engineer is mapping where AI help could fit in his team's process: learning an old repository, writing code in the editor, reviewing pull requests, and chasing hard bugs from the terminal. He wants to know whether one vendor covers all of these stages.

Qodo deploys Claude across the software development lifecycle through four products. Qodo Aware helps teams understand unfamiliar codebases by explaining complex dependencies. Qodo Gen is an IDE extension that generates tests and identifies bugs during development, before code review. Qodo Merge reviews pull requests, at the point where delays often bottleneck releases. Qodo Command is a CLI (command-line) agent that traces intricate code paths to find fixes for complex bugs. Anthropic's customer story on Qodo describes the flow as running from planning and code generation in Qodo Gen or Qodo Command through review in Qodo Merge.